**What am I supposed to put in `instructions` on my Claude Code channel server? Is it just a description for humans?**

Claude is the reader. A channel is an MCP server that pushes events into a Claude Code session, and when it connects, Claude Code delivers the `instructions` string to Claude as context. Use it to say which events Claude should expect, whether it should reply, and how to route replies if it should.

A one-way webhook channel written in TypeScript passes this in its `Server` options:

```ts
instructions: 'Events from the webhook channel arrive as <channel source="webhook" ...>. They are one-way: read them and act, no reply expected.',
```

Channels are in research preview, and Team and Enterprise organizations must enable them explicitly.